**Which write operations do the Compliance API session endpoints support?** Designing a client and want to know whether to model delete and restore.

None, so model neither. Both endpoint families for Claude Enterprise organizations, local sessions (on users' machines) and remote sessions (such as Cowork in the cloud), are read-only: you list sessions and retrieve transcripts, and you can't delete either kind through them.

Restore is absent as well. A remote session can be deleted by something else, for example when the chat or scheduled task that started it is deleted. After that, the remote session endpoints no longer return the session, its messages endpoint answers 404 Not Found, and the Compliance API gives you no way to get the transcript back.